**Troubleshooting: two 400 errors about assistant messages in the Claude API**

Both problems below return HTTP 400 with the type `invalid_request_error`. The message text tells them apart.

**Symptom A**

```text
This model does not support assistant message prefill. The conversation must end with a user message.
```

*Cause:* The request prefills the reply, meaning that its last message is an assistant message. Claude 4.6 and later models reject this, and so does Claude Mythos Preview.

*Fix:* End the conversation with a user message. Shape the reply with structured outputs (on models that support them), instructions in the system prompt, or `output_config.format`.

**Symptom B**

The message opens with a block position, for example `messages.1.content.0`, and contains:

```text
`thinking` or `redacted_thinking` blocks in the latest assistant message cannot be modified. These blocks must remain as they were in the original response.
```

*Cause:* The thinking blocks you sent differ from the ones the API returned, which can trigger this error. The position points at the offending block.

*Fix:* During tool use, return each `thinking` and `redacted_thinking` block from the assistant turn unaltered. A block with an empty `thinking` field must go back as well. Inspect any code that filters content by type, and confirm that it keeps both kinds.

*A fix that may fail:* Setting `prefix_mismatch_behavior` might leave Symptom B in place. The prefix check is a separate failure, recognizable by an error stating that a block is bound to a different conversation.